Launch is six weeks out for a wedding seating planner, and the founder would like to drop the password form and let couples enter with the Claude accounts they already have. She asks whether she can count on it for launch day.

The Claude Platform feature for this is signing in with Claude, and its status bears on her decision. It is a Beta Service, which means prerelease software. Anthropic provides it under her agreement with Anthropic, such as the Commercial Terms of Service, together with the Service Specific Terms. Endpoints, parameters, and behavior can all change while the beta lasts, and the feature might not be suitable for production use. Before removing the password form, she should read both sets of terms and expect that an integration written today may need updating during the beta.